**Teaching Claude Code one package's testing patterns**

To teach Claude Code how the API package in a monorepo is tested, write the patterns as Markdown beneath a short frontmatter block that names and describes them:

```markdown
---
name: api-testing
description: Testing patterns for the API package. Use when writing or modifying tests in packages/api/.
---

## Patterns

- Use `supertest` for HTTP assertions, not raw fetch
- Always wrap database tests in a transaction that rolls back
```

Make a folder for it with `mkdir -p packages/api/.claude/skills/api-testing` and save the text there as `SKILL.md`. The result is a per-directory skill called api-testing.